The one-way NDA questionnaire in the nda-review skill of Anthropic's commercial-legal plugin has three questions. The first asks whether the user is the only party disclosing confidential information. The second asks whether this is a limited, specific disclosure, for example sharing technology with a vendor who will work on it. The third asks whether the NDA relates to M&A, employment or investment. A yes to the third means stop and route to Legal, since the skill is for commercial MNDAs (mutual NDAs) only.